A spend limit increase request is a Claude Enterprise member's request for a higher spend limit. It is created when the member clicks **Request more usage** in claude.ai. The Spend Limits API does not create these requests. Its endpoints under `/v1/organizations/spend_limit_increase_requests` list the requests that members have sent, retrieve one by ID, and approve or deny it.